Whether a plant runs Oracle NetSuite or Infor M3 makes no difference to a Claude for Manufacturing skill deciding if the ERP is live: it looks for `live (supported)` on the profile's ERP line. Likewise any maintenance system counts as connected once its CMMS line reads `live (custom)`. The rule behind both cases is that skills read the state and ignore the vendor name. A further marker, `connector options not reviewed`, identifies a system whose Step 12 options were put off during onboarding.